**I want my agent to fan a big job out across lots of background agents, and to come up with its own helpers when needed. Which `multiagent` type in Claude Managed Agents handles that?**

Use `multiagent_20261001`. The fan-out that you describe is a workflow run: the agent writes a program that runs many agents in the background and combines their results. An agent of the `coordinator` type can't start workflow runs, and it can't define subagents itself.

The two types do overlap. The API accepts both, and either one lets the agent delegate to subagents that you list and consult an advisor model. When that is all an agent does, `coordinator` is sufficient.

Multiagent orchestration is in beta and needs the `managed-agents-2026-04-01` header. On Amazon Bedrock only `coordinator` is accepted, and advisor models aren't available.